Nine groups make up the overview that a user of Anthropic's Commercial Counsel plugin sees when editing their practice profile, the stored configuration of how their contracts team works. They run from Company / who you are through Risk posture, People, Playbook positions, NDA triage preferences, Review preferences, House style and Workflow to Integrations. Beside each one Claude is to give a single line summarizing the value currently set. Showing this grouped map is a step of the `/commercial-legal:customize` skill in the claude-for-legal repository.